**I've written plenty of creative briefs, and over-specifying kills them. How detailed does the canvas-design skill want the philosophy to be?**

Anthropic's canvas-design skill, in the anthropics/skills repository, addresses this with a guideline called "Leave creative space." When writing the design philosophy, the aesthetic movement that comes before the artwork, Claude is told to remain specific about the aesthetic direction while staying concise. The reason given is that the next Claude, the one that expresses the philosophy visually, needs room to make interpretive choices, and to make them at a very high level of craftsmanship.